`CMA_INFERENCE__MODEL_ID_PREFIX`, or `inference.model_id_prefix` in the settings file, is a `bedrock`-only setting of a self-hosted Claude Managed Agents server. The server puts its text in front of each model ID. The default has two forms and follows `inference.api`, the setting that picks the Amazon Bedrock API: it is `us.anthropic.` ordinarily and `anthropic.` when `inference.api` is `messages`.